Handing work off to Claude, beyond chatting with it, is how Anthropic characterizes Claude Cowork. A user does this by describing what they need and directing Cowork to the source material for the job. Anthropic gives this account of the product in an on-demand webinar listed among its nonprofit resources, titled "Cowork for Nonprofits."